`claude plugin validate <path>` is the Claude Code command that catches misspelled keys in `marketplace.json`, the file that defines a plugin marketplace. It reports each unknown key as a warning.

```bash
claude plugin validate <path>
```

The check matters because loading doesn't catch these mistakes: Claude Code ignores an unknown top-level key or plugin-entry key rather than rejecting it.